**Q: I heard companies with a BAA and Legacy ZDR shouldn't tick the "no PHI" box in the portal. Is telling the account team by email a valid way around that?**

No, the rule covers both routes. A company that has a Business Associate Agreement (BAA) with Anthropic together with Legacy Zero Data Retention (ZDR) must not confirm that its current organization is free of protected health information (PHI). That holds in the Verification Portal and equally through the account team.

The route for such a company is to use Enterprise Frontier Safeguards (EFS) in a new organization on Claude Platform. This instruction is triggered by having the two arrangements at once, BAA plus Legacy ZDR, so check both before accepting the EFS terms.